A product designer at a tutoring startup worries that students will abandon a tutor that sounds stiff, and he asks how another company weighed tone when picking a model.

StudyFetch faced that question and built its platform on Claude from the start. Anthropic's case study gives two reasons: Claude's natural communication style and its ability to handle large amounts of educational content. Esan Durrani, StudyFetch's CEO and co-founder, said, "We saw immediately that Claude sounded much more human than other AI models." His reasoning was that students need to feel comfortable engaging with an AI tutor. Of Spark.E, StudyFetch's tutor, he said it "needs to sound friendly and natural—not like a robot." The comparison with other models is Durrani's own impression, and the quotation names no specific Claude version.